**Code review: removing a workspace's Claude Tag instructions**

The author wants a Slack workspace to stop storing its own Claude Tag instructions and inherit them instead. The script calls the Claude API's beta Update Slack Workspace endpoint:

```bash
curl https://api.anthropic.com/v1/organizations/claude_tag/slack_workspaces/$ID \
    -H 'Content-Type: application/json' \
    -H 'anthropic-version: 2026-10-21' \
    -H 'anthropic-beta: experimental-claude-tag-2026-10-21' \
    -H "Authorization: Bearer $ANTHROPIC_API_KEY" \
    -d '{"settings": {"enabled": true}}'
```

**Comment 1, blocking.** The body was adapted from a request that sent `{"settings": {"enabled": true, "instructions": "Keep replies short."}}`, with the `instructions` key deleted. Deleting the key does not remove the stored text, because this endpoint leaves omitted settings unchanged. To clear the value so that the workspace inherits it, send null:

```bash
    -d '{"settings": {"enabled": true, "instructions": null}}'
```

**Comment 2, suggestion.** Nothing checks `$ID` before it enters the URL. The `id` path parameter is the workspace's identifier, and it starts with `slws_`. A prefix test would catch a wrong value early:

```bash
case "$ID" in slws_*) ;; *) echo "unexpected workspace id"; exit 1 ;; esac
```

**Comment 3, no change needed.** The `anthropic-version` and `anthropic-beta` headers are both optional for this endpoint. The values here, `2026-10-21` and `experimental-claude-tag-2026-10-21`, match Anthropic's example request, so they can stay.

**Comment 4, approved.** The body shape is right. Changes belong inside the `settings` parameter, of type `BetaClaudeTagSettingsUpdate`, and the script nests `enabled` there correctly.